Setting up a new hire's laptop, helpdesk technician Luis runs the check that confirms Claude Desktop can talk to the company's gateway. It tells him that the model was rejected, and he spends an hour verifying model names that are all correct. The real cause is a certificate that was never installed on the laptop.

Claude Desktop v1.52386.0 (2026-09-10) improved the connection test in third-party (3P) deployments for this case. Against a gateway that requires a TLS client certificate that the device doesn't have, the result stopped reporting the model as rejected. It said instead that the device did not present a certificate the gateway accepts, so the connection could not be tested. On that version or later, the message points Luis to the device's certificate instead of the model.